At the end of a virtual warehouse inspection, Kwame's app should clear every video at once, the inspector's own included.

For this, the Zoom plugin's Windows Video SDK example provides `VideoCanvasManager::UnsubscribeAll()`, which it calls from `onSessionLeave` and from the class destructor. The local video comes first: if both the self canvas and self window exist, the method unsubscribes, destroys the window and resets both pointers to `nullptr`.

```cpp
if (m_selfCanvas && m_selfVideoWindow) {
    m_selfCanvas->unSubscribeWithView(m_selfVideoWindow);
    DestroyVideoWindow(m_selfVideoWindow);
    m_selfVideoWindow = nullptr;
    m_selfCanvas = nullptr;
}
```

Remote users are handled in two loops. The first walks `m_userCanvases`, finds each user's window in `m_userWindows` and calls `unSubscribeWithView` on it. The second destroys all remote windows, so every canvas is unsubscribed before any remote window is destroyed. Both maps are then emptied with `m_userCanvases.clear()` and `m_userWindows.clear()`.